**A shared Grid channel stays silent after the obvious fix**

A retailer's finance and operations groups use separate workspaces in one Slack Enterprise Grid and share a planning channel. Mentioning Claude there brings a notice that starts "Claude is off in channels shared across your Slack workspaces". Lena, an Owner, turns on the channel's own **Enable Claude Tag in this channel** switch, yet the notice returns.

In Claude Tag, this notice means the **Respond in all channels** switch is off, and a channel's own switch can't clear it. The setting belongs to the **Slack** page. An Owner or a Claude Tag admin opens `claude.ai/admin-settings/claude-tag`, goes to the **Channels** tab under **Claude's access**, selects the **Slack** row instead of the channel, and turns on **Respond in all channels** on the **General** tab. Lena then mentions Claude in the shared channel, where a reply confirms the change.